**I'm a PM and built a Claude Design prototype in the desktop app. I've never touched Claude Code. How does my engineer pick it up from here?**

Your part is one step: use Share to give the engineer edit access to the design. They need a Claude account to be invited. Choose "Can edit" for this handoff, and not view or comment access.

The engineer does the rest. They start Claude Code inside the product's repository, paste in the link to the design, and ask Claude to implement it. Claude Code opens the prototype itself, so the build draws on the actual artboards (the individual screens) and their components. The same steps apply to any Claude Design prototype created outside Claude Code, including one from a web conversation.